`AnthropicClient` is the client class of the Anthropic C# SDK, instantiated with `var client = new AnthropicClient();`. The class ships in a package called simply `Anthropic`. In the Claude API quickstart, that package is added to a console project named `ClaudeQuickstart`, and the finished program is launched with `dotnet run`.

```bash
dotnet new console -n ClaudeQuickstart
cd ClaudeQuickstart
dotnet add package Anthropic
```

```csharp
using Anthropic;

var client = new AnthropicClient();
```

```bash
dotnet run
```